**Timeline: one session from webhook to teardown**

Consider a Claude Managed Agents deployment with a self-hosted environment, webhook-driven wake and a fresh sandbox for every session, written with the TypeScript SDK. Different credentials matter at different moments.

1. **A webhook arrives.** The handler calls `client.beta.webhooks.unwrap()` to verify the signature. The call needs no key passed in, because the SDK looks up `ANTHROPIC_WEBHOOK_SIGNING_KEY`, whose value has the form `whsec_...`.

2. **The worker authenticates.** The environment key (`sk-ant-oat01-...`) is set twice: as `authToken` on the client and as `environmentKey` on `EnvironmentWorker`. Python spells these `auth_token=` and `environment_key=`.

3. **A work item is claimed.** Anthropic includes a per-session `secret` on it. That value authorizes posting the session's events and reading and writing its attached memory stores.

4. **The sandbox starts.** Nothing carries the secret across this boundary for you. Forward it as `ANTHROPIC_WORK_SECRET`, which `.handleItem()` falls back to when servicing the already-claimed item, or pass `workSecret` explicitly (`work_secret=` in Python, `WorkSecret` in Go). Send it to this sandbox alone. Baking it into an image, writing it to a shared volume and printing it to a log are all ruled out.

5. **The session ends.** On teardown the SDK worker removes its working copy of the memory stores from `/mnt/memory/`. If the worker is killed first, those files stay where they are, so plan for removing them.

Steps 2 and 5 differ on Claude Platform on AWS and Claude Models on Google Cloud (Anthropic managed). Console-generated environment keys do not work there, and self-hosted sessions cannot use memory stores.